**`k12-check-for-understanding`: describe only what is drawn**

The `k12-check-for-understanding` skill, found in Anthropic's anthropics/k12-teacher-skills repository, limits the text description of a figure in a math check to what the picture carries. Comparisons are the case it spells out: a comparison needs both things to be drawn. When the page shows a single coin, the phrase "one of the smaller coins in the jar" breaks the rule, because it reports something that no reader can see.